**Architecture decision record: choosing a product surface for Claude's thinking**

*Context.* Our analysis service needs thinking, the feature that lets Claude reason through a problem before answering. We deploy to more than one cloud and use Opus and Sonnet models. We had to learn whether cloud, model or product limits our options.

*Cloud.* Thinking is stable on every platform we considered: the Claude API, Claude Platform on AWS, Amazon Bedrock, Amazon Bedrock (bedrock-runtime), Microsoft Foundry, and Claude Models on Google Cloud in both the Anthropic-managed and Google-managed forms. The feature is also eligible for zero data retention (ZDR), though restrictions apply to Covered Models.

*Model.* These Opus and Sonnet IDs support thinking:

| Family | Model IDs |
|---|---|
| Opus | `claude-opus-5-6`, `claude-opus-5-5`, `claude-opus-5`, `claude-opus-4-8`, `claude-opus-4-7`, `claude-opus-4-6`, `claude-opus-4-5-20251101` |
| Sonnet | `claude-sonnet-5-6`, `claude-sonnet-5-5`, `claude-sonnet-5`, `claude-sonnet-4-6` |

*Product.* This is where the options differ. With the Messages API, each request controls the feature through its `thinking` parameter. With Managed Agents, thinking is always on, the product picks the configuration, and the agent definition contains no `thinking` field for us to set.

*Decision.* Components that must choose their thinking settings request by request use the Messages API. Components that can accept always-on thinking under a configuration we don't set may use Managed Agents.

*Consequences.* Our shared configuration library must not copy a `thinking` setting into a Managed Agents agent definition, because the field doesn't exist there. Any new Opus or Sonnet ID is checked for thinking support before it enters the service.